Kenji teaches an evening programming class where everyone uses the Claude extension for VS Code. One student says Claude asked before looking at her terminal history, while another says he saw no such request. Kenji wants to explain the difference.

The mode each student is in can account for it. A lookup here means Claude checking recent commands and their output in the integrated terminal, or checking which files are open in tabs. The Claude changelog of December 13, 2026 divides the modes into two groups. In Auto, which is the default, in Plan, or in Bypass permissions mode, Claude might not ask before a lookup. In Manual or Accept edits mode, it asks first. A student who wants to be asked can work in Manual or Accept edits mode. These lookups are not available in some setups, including third-party providers or with telemetry turned off.